**Paying twice: how the ap-processor skill guards against duplicates**

Accounts payable (AP) is the work of recording and paying the bills a business owes its vendors. Anthropic's Small Business plugin, published in the anthropics/knowledge-work-plugins GitHub repository, includes an AP skill called ap-processor. Its reference file gotchas.md catalogs eight failure modes that pay a bill twice, pay the wrong one, or quietly wreck the books. Each entry explains why the failure matters and shows a bad and a good example.

The file calls duplicate payment the most expensive thing that goes wrong in AP. It also calls the problem quiet, because a vendor rarely phones to report an overpayment. Two of the eight gotchas describe how it happens.

The first route is one invoice arriving through two channels. An invoice comes in as an emailed PDF and is staged as a bill, meaning it is entered in the books as owed. Later the same invoice appears as a line on the vendor's statement with a different reference, is staged as a second bill, and both get paid. To block this, the skill tells Claude to match on vendor plus invoice number before coding anything, that is, before assigning a bill to an account. When a pair matches, Claude is to flag it, name both sources, and let the owner confirm. The rule on statements is stated flatly: "Statements never create entries on their own."

The second route is a card charge from Ramp or Expensify. Such a charge has already been paid, so staging it as a payable creates a liability that does not exist and sets up a real double payment. The mistake occurs when the card feed and the bill inbox are processed into the same payables list. The skill has Claude code card charges without staging them for payment, hold them in a separate bucket, and say so in the summary.